Tightening network rules, a platform engineer named Ravi wants his agent's shell cut off from the internet while its error-tracker tools keep working. He deletes one line that looks permissive, and the next session dies with `mcp_egress_blocked_error`.

In a Claude Managed Agents environment with `networking.type: limited`, two separate settings apply. `allowed_hosts` gates what shell commands in the sandbox can reach. `allow_mcp_servers: true` is a distinct opt-in for the platform's own connection to the MCP servers that the agent declares. Dropping `allow_mcp_servers` makes the session fail with the error that Ravi saw.

The Sentry triage quickstart in Anthropic's claude-quickstarts repository has the combination he wants. It keeps `allowed_hosts: []` together with `allow_mcp_servers: true`, so `bash` has no network and Sentry is reachable only through the MCP tools.